**Reading cosine similarity scores**

Cosine similarity, the measure a vector database uses to compare embeddings in a RAG (retrieval-augmented generation) pipeline with Claude, produces scores from -1 to 1. A value close to 1 means the two embeddings are very similar. A value close to 0 means the vectors are perpendicular, so they are unrelated. A value close to -1 means they are completely opposite. The score is the cosine of the angle between the two vectors.